**The webhook callback URL in the MCP Events extension**

The callback URL is the address to which an MCP server POSTs events under webhook delivery in SEP-3415, the Model Context Protocol Events extension (created 2026-10-05, Final). It does not need to point at the client itself. One common deployment places a forward proxy at that URL. Events travel from the upstream system to the MCP server, arrive at the proxy as webhook POSTs, and reach the client when the proxy serves them by poll or push.